**I'm building a chatbot for Zoom Team Chat. Is there one list of the size limits I need to respect in message cards?**

Yes. The partner-built Zoom plugin in the anthropics/knowledge-work-plugins repository has a message card reference in its team-chat skill. A message card is the structured message a chatbot sends, built from components such as text, buttons, key-value fields and dropdowns. The reference gives five limits:

| Component | Limit |
|---|---|
| Message text | 4,096 characters |
| Button text | 40 characters |
| Field key/value | 256 characters each |
| Dropdown options | 100 options |
| Buttons per message | 5 buttons |

The 256-character figure applies separately to a field's key and to its value.